**Compaction at a token threshold under the thread helper**

Compaction at a token threshold has the API summarize a conversation into a `compaction` block. Message threads (beta) accept one form of the `compact_20260112` edit on the Claude API, Claude Platform on AWS, and Claude in Microsoft Foundry. Following a response with `stop_reason: "compaction"`, the SDK thread helper's next turn receives a 404 error. The helper then either replays the full conversation, block included, in a new create request, or stops using `thread`. The API might not store that replay, because messages precede the block. If so, the helper replays every turn or drops `thread`.